**The Configure link in Claude Tag**

The Configure link appears under any Claude reply in a Claude Tag channel, and selecting it opens the channel's settings page. That page is where channel instructions are edited, meaning the rules a person writes for Claude to read in every new thread. Edits to the instructions apply to new threads, so the way to check a change is to start a fresh thread and test it there.